**Our customer-managed key is live on the default workspace. For a brand-new organization webhook endpoint, do I need an extra step to get it encrypted?**

No extra step is needed. Creating the endpoint with `POST /v1/organizations/webhooks` while the key is in effect encrypts all three covered values with it: `name`, `description`, and the signing secret.

Existing endpoints in this Claude API beta are handled value by value:

| Request | What it encrypts with your key |
| --- | --- |
| Any update, whichever field it changes | `name` and `description` |
| Replacing the secret | The signing secret |

Fields such as `url` aren't encrypted with your key by any of these requests. Once the key encrypts a value, the endpoint depends on the key being usable.